**Q: For Qt, I assume the Zoom raw data delegate has to be a separate class from the widget that displays the video. Correct?**

No. The Qt example in the Zoom plugin's Video SDK Linux guide uses a single class, `QtVideoWidget`, which inherits from both `QWidget` and `IZoomVideoSDKRawDataPipeDelegate`, the interface that receives raw frames.

For every frame, it allocates a buffer of `width * height * 3` bytes, converts the YUV planes to RGB into that buffer, and wraps the result in a `QImage` with `QImage::Format_RGB888`. A cleanup function passed to the image deletes the buffer:

```cpp
unsigned char* rgbBuffer = new unsigned char[width * height * 3];
ConvertYUV420ToRGB(data->GetYBuffer(), data->GetUBuffer(), data->GetVBuffer(),
                  width, height, rgbBuffer);

QImage img(rgbBuffer, width, height, width * 3, QImage::Format_RGB888,
          [](void* ptr) { delete[] (unsigned char*)ptr; }, rgbBuffer);
```